Charm Industrial uses marketing operations agents powered by Claude. The agents manage marketing backlogs, generate blog post drafts and support outbound communications for the carbon removal company. According to Anthropic's case study, they automate tasks that previously required dedicated staff time, and the case study counts this marketing automation among Charm's key implementations of Claude.